Getting a headless bot into a Zoom meeting takes a `JoinParam` with `userType` set to `SDK_UT_WITHOUT_LOGIN` and five fields filled in: `meetingNumber`, `userName`, `psw`, `isVideoOff` and `isAudioOff`.

```cpp
JoinParam join_param;
join_param.userType = SDK_UT_WITHOUT_LOGIN;

auto& params = join_param.param.withoutloginuserJoin;
params.meetingNumber = 1234567890;
params.userName = "Bot";
params.psw = "password";
params.isVideoOff = true;
params.isAudioOff = false;

meeting_service->Join(join_param);
```

In the quick start of the partner-built Zoom plugin's `meeting-sdk/linux` skill, which covers the Zoom Meeting SDK for Linux, this code runs once authentication has succeeded: it sits behind the check `ret == AUTHRET_SUCCESS` inside the `onAuthenticationReturn(AuthResult ret)` callback.